Counting is per tool, not per server, when MCP servers are wrapped as custom tools in Claude Managed Agents (beta). Two internal servers with 120 tools each use 240 entries, and adding the built-in agent toolset brings the total to 241, which fits. A third server with 20 more tools would raise it to 261, which does not. The ceiling is 256 entries, so an agent that keeps the built-in toolset can carry 255 wrapped tools at most. The limit applies to the agent's `tools` array.